**Three familiar Claude Console tasks that move elsewhere on Claude Platform on AWS**

Developers used to the Claude Console will find that some jobs happen in different places on Claude Platform on AWS. Deciding who has access is done with AWS IAM, so the **Members** page does not apply. Checking Claude Code consumption means opening **Usage**, because no **Claude Code** page is offered. Key management leaves the Claude Console, whose **API keys** page is unavailable, and takes place in the AWS Console under **Claude Platform on AWS → API keys**.